Priya has time this sprint to update only one of two agents built on Claude. One answers short questions and rarely passes a few turns. The other carries a very long history of file edits and tool output. She wants to start where faster first responses are most likely.

Anthropic's guidance on message threads points to the second agent. Message threads is a Messages API feature, in public beta since November 2, 2026, that lets an agent send only what is new since the last turn. According to Anthropic, the more context an agent carries, the more message threads can reduce time to first token, which is the wait before Claude starts responding. The reason is that resending history adds time once a conversation reaches hundreds of thousands of tokens. Priya would add the `thread` parameter to the long-history agent's requests first.